**Who can send an Agent Proxy secrets file entry**

The secrets file of Claude Code's self-hosted Agent Proxy doesn't mark what kind of secret each entry contains. Anyone allowed to edit credentials saved in your organization's settings can make any secret reference (`secret:<id>`) name any entry. That person can then have the entry's secret sent, for example in a bearer header, to every host in the entry's `allowed_hosts`. Store in the file only secrets that you would trust to everyone who can edit credentials.